The validation requirements of the sample REST API prompt in Anthropic's guide "Scaling agentic coding across your organization" give Claude Code five checks to implement in a user-management API. Email format is validated with a proper regex. Required fields are validated for all inputs. Data types and length constraints are enforced. Duplicate emails are prevented, and the password confirmation has to match during registration.